"Per-user preferences and project context." is the kind of sentence that tells an agent what it will find in a store of persistent text documents. In Claude Managed Agents, that sentence reaches the agent itself, so its author should be addressing the model and not a person. The place to put it is the `description` of the memory store, which is supplied at creation through `client.beta.memory_stores.create` in the Python SDK. Memory stores are in public beta.